An on-call engineer gets a report that a live support agent answered badly, and she has to work out where the fault lies. At Delight.ai, the internal tool for this is a conversation debugger that the team built with Claude Code. Clara Park, who works on Sendbird's AI/ML team, described what it does when an agent has a problem in production. The tool fetches the conversation log, surfaces the system prompt, and shows the expected behavior and the actual behavior side by side. The team then runs that analysis through Opus to pinpoint where to make the fix. The debugger is the first of two internal tools Park named; the second is a regression testing tool used before an agent goes into production.